**Q: Why does every model in ClaudeForFoundationModels carry a list of "capabilities"? Couldn't the package send all the options and let the API ignore the ones that don't apply?**

It can't, because sending a request field that a model rejects is a hard error. In this beta Swift package, each `ClaudeModel` declares what it accepts: sampling parameters, effort levels, adaptive thinking, structured output and image input. The bridge between Apple's Foundation Models framework and Claude reads that declaration to decide which request fields to send.

Compiled-in constants such as `.opus5_5` already carry the right capabilities. You declare them yourself only for a model ID that isn't compiled in.